Two empty fields stare back at Dmitri as he starts his first release of the Claude Agent SDK for Python. Both ask for a version, and his instinct is to type the same number into each.

The fields describe different things. The release workflow in `.github/workflows/publish.yml`, a GitHub Actions workflow that is triggered manually from the Actions tab, takes these two inputs:

- `version` is the package version to publish, for example `0.1.5`.
- `claude_code_version` is the Claude Code CLI version to bundle, for example `2.0.0` or `latest`.

The SDK package ships with the Claude Code CLI inside it, which is why the second input exists. Dmitri enters the new SDK package number in `version`. In `claude_code_version` he enters either an exact CLI version such as `2.0.0` or the word `latest`.